**Example `resources/read` response with `ttlMs` and `cacheScope` in MCP**

A `resources/read` response in the Model Context Protocol (MCP) 2026-07-28 schema returns the resource data in the `contents` array. This one also has caching hints: `ttlMs` says how many milliseconds the client MAY cache the response, and `cacheScope` gives the intended scope of that cache.

```json
{
  "jsonrpc": "2.0",
  "id": "read-resource-with-ttl-example",
  "result": {
    "resultType": "complete",
    "contents": [
      {
        "uri": "file:///project/src/main.rs",
        "mimeType": "text/x-rust",
        "text": "fn main() {\n    println!(\"Hello world!\");\n}"
      }
    ],
    "ttlMs": 60000,
    "cacheScope": "private"
  }
}
```